**I'm early in my career and wondering how Claude changed people's jobs at Satispay. What happened to junior and senior engineers?**

Anthropic's case study reported that early-career engineers at Satispay were operating with far more independence on a codebase that used to slow them down, while senior engineers were spending more of their time on architecture. The team was planning to ship roughly 50% more features in the first half of the year, which was a plan and not a measured result. Chief Technology Officer Fabio Rapposelli described the direction like this: "We're moving to a model where the engineer becomes an engineering manager of agents. Individual engineers are operating above their years because the agents close the gap."